**A jump in tokens on the day of migration**

If a Claude Enterprise dashboard shows larger usage numbers right after switching data sources, wider coverage may be the cause. Activity in products such as Claude Code in the terminal, Cowork, and text chats in Claude was never part of the legacy `/v1/organizations/usage_report/messages` report. Claude Enterprise organizations can't use that endpoint or `/v1/organizations/cost_report`, and the replacement that does include those products is the beta Usage and Cost Analytics API.